**Q: Need each colleague's user ID and org role, keyed by email. Python, Claude Admin API. What's the call?**

`client.organization.users.list` is the one. It lists the members of your organization, and every user it returns carries an `id`, an `email` and a `role`, which covers the lookup you want.

```python
client = anthropic.Anthropic()

users = client.organization.users.list(limit=10)

by_email = {}
for user in users:
    by_email[user.email] = (user.id, user.role)
```

The default client picks up an Admin API key from `ANTHROPIC_API_KEY` or an access token from `ANTHROPIC_AUTH_TOKEN`. The loop fetches further pages automatically, so `limit=10` is the page size and the dictionary is not capped at ten entries. In a Claude Console organization, the organization-level roles are `user`, `claude_code_user`, `developer`, `billing` and `admin`.